After an earlier analysis, Lena put a rarely used feature of her print server behind a new setting that operators must turn on. She now asks whether that new setting could interact badly with the existing ones.

The attack-surface-analysis pipeline in the Claude Security plugin for Claude Code divides this work between stages. Stage 1 covers what the default configuration reaches. Stage 3, the Configuration Interaction Audit, covers how non-default option combinations interact. The two compose: once the user has applied an opt-in gate from stage 1, the option that it adds is a dependency for a later run of the stage 3 audit to validate. Lena's next step is to run the Configuration Interaction Audit with the gate in place.